# Side by side: two requests to the same Compliance API endpoint

Adding `user_ids[]` to a List chats call changes which other parameters are legal. Both requests below are for Claude Enterprise organizations and send a Compliance Access Key in `x-api-key` plus `anthropic-version: 2026-10-21`.

```bash
# A: organization-wide, by update time
curl --fail-with-body -sS -G \
  "https://api.anthropic.com/v1/compliance/apps/chats" \
  -H "x-api-key: $ANTHROPIC_COMPLIANCE_ACCESS_KEY" \
  -H "anthropic-version: 2026-10-21" \
  --data-urlencode "order_by=updated_at" \
  --data-urlencode "updated_at.gte=2025-06-01T00:00:00Z" \
  --data-urlencode "limit=100"

# B: one named user, by creation time
curl --fail-with-body -sS -G \
  "https://api.anthropic.com/v1/compliance/apps/chats" \
  -H "x-api-key: $ANTHROPIC_COMPLIANCE_ACCESS_KEY" \
  -H "anthropic-version: 2026-10-21" \
  --data-urlencode "user_ids[]=user_01WxYzAbCdEfGhJkMnPqRsTu" \
  --data-urlencode "created_at.gte=2025-06-01T00:00:00Z" \
  --data-urlencode "limit=100"
```

| | A: organization-wide (default) | B: user-filtered |
|---|---|---|
| `user_ids[]` | Omitted | 1–10 values |
| Coverage | Every chat the key covers | The named users' chats |
| Sort key | `created_at` or `updated_at` | `created_at` only |
| Paging | Forward with `after_id` | `after_id` and `before_id` |
| `project_ids[]` | Not available | Available |

Request B suits a legal hold on named custodians, the people whose chats must be collected. Their IDs come from List organization users, and the result is an export in creation order. Following the same custodians by update time calls for request A, with their chats picked out of its results.

Mixing parts of A and B produces 400 errors. Copying `order_by=updated_at` into B is rejected. Copying an `updated_at.*` bound into B is deprecated, with a 400 rejection after September 22, 2026. Request A has a trap of its own: its cursors are bound to the sort key, so an `after_id` issued under `updated_at` fails with 400 when sent under `created_at`, and the reverse also fails.